**Q: I run a security team. What do Arctic Wolf, Cogent and HackerOne offer that put them on the Powered by Claude list?**

All three are tagged Cybersecurity in the Powered by Claude directory on claude.com. The Arctic Wolf AI Security Assistant gives customers self-guided access to security insights within the Aurora Platform, combining the platform's data lake with expertise from Arctic Wolf's global SOCs (security operations centers). Cogent calls itself the world's first AI Taskforce for enterprise cybersecurity teams and says it fully automates the Vulnerability Management lifecycle. HackerOne's entry is Hai, a coordinated team of AI agents that analyzes findings, prioritizes validated risk, generates actionable guidance and mobilizes fixes across workflows.